**What did Anthropic actually announce in that "Claude takes research to new places" post?**

That post, dated April 15, 2025, introduced two capabilities for the Claude apps. The first was Research, a feature in which Claude searches the web and a user's work context to produce a comprehensive answer. The second was a Google Workspace integration, which connects a user's email, calendar and documents to Claude. Anthropic presented the two together as making Claude "a more informed and capable collaborator", and they are meant to work in combination: Research can draw on connected Google Workspace content as well as on the web.